**How do I shut off Claude plugins for our entire company at once?**

An Owner of a Claude Team or Enterprise organization does this with one switch. Open **Policy** in **Organization settings** and turn off the switch for plugins and skills. If **Organization settings** lists **Plugins & skills** or **Skills**, **Policy** is a tab on that page. Otherwise it is a page under **Library**. To restore plugins and skills, turn the same switch back on.

The switch covers skills as well as plugins. Before using it, note that Claude Desktop may remove the synced plugins and skills it saved on members' computers, along with any changes members made to them. The plugins and skills download again when you re-enable them, but those changes don't come back.